**Q: I'm still learning M&A. Why would a deal-focused company profile like S&P Global's IB tear sheet bother with ownership at all?**

A: Because, in the view of the Investment Banking / M&A reference for S&P Global's tear-sheet skill, ownership structure directly affects deal complexity. It names three cases: a widely held public company, a founder-controlled company and a PE-backed (private-equity-backed) company. Each of these, it says, requires a fundamentally different deal approach. That is the rationale given for the tear sheet's Ownership Snapshot, which reports top institutional holders, aggregate insider ownership and, for PE-backed companies, the sponsor, acquisition year and stake, provided the data tools return ownership information.